When a week's sales come in more than 10% below those of the 7 days before, the result is red; a dip between -10% and 0% is yellow, and level or rising sales at 0% or above are green. These cutoffs are defaults the owner can edit, and they define the 7-day sales trend in the business-pulse skill of Anthropic's Small Business plugin.